**The second thing a continue turn needs**

To continue a stored conversation, a Claude Messages API client sends only the messages since the previous response, leaves out `system` and `tools`, and points at that response's `id`:

```json
"thread": {"type": "continue", "previous_message_id": "<previous id>"}
```

That body field is half of the requirement. Because this feature, called message threads, is in beta, the request must also carry a beta header, a value that opts the request in to a feature not yet in the standard API. For threads, the value is `message-threads-2026-08-12`.